Teams building on Amazon Bedrock, Microsoft Foundry, or Google Cloud's Vertex AI had access to a million tokens of context at the general availability announcement, as did those using the Claude Platform natively. Anthropic listed all four as places where 1M context was available that day. The models carrying the window were Claude Sonnet 4.6 and Claude Opus 4.6.